Purple gradients on white backgrounds, predictable layouts, cookie-cutter design and overused font families such as Inter, Roboto, Arial and system fonts are treated as marks of generic AI-generated aesthetics. Repeating a common choice from one generation to the next, with Space Grotesk as the named example, is also ruled out, and Claude is asked to vary its themes, fonts and aesthetics instead. These prohibitions appear in frontend-design, the example skill (custom instructions that extend Claude's capabilities) in Anthropic's article "How to create Skills: Key steps, limitations, and examples," dated November 19, 2025.